While splitting her long instructions for Claude into several files, a grant writer hits a snag: some requests need both her budget notes and her narrative notes. She worries that each file must be an either-or choice. Anthropic's guide "How to create Skills" removes that worry. It describes a "menu" approach, in which a skill's SKILL.md file lists what is available and references separate files by relative path. Those files, the guide says, "don't need to represent mutually exclusive paths." The key principle is to break content into reasonable chunks and let Claude select what is needed for the task at hand. She can keep budget and narrative guidance in separate files without forcing them into exclusive branches, and describe each one in SKILL.md.